Profile credentials and helper-script credentials are the preferred choice in Claude Desktop on 3P (third-party inference) wherever the provider supports them. An administrator who still wants a fixed secret for Amazon Bedrock inference, such as an Amazon Bedrock API key for a proof of concept, can store it as a static bearer token in the managed configuration. That string goes in `inferenceBedrockBearerToken`, which the app has supported since version 1.2581.0.